**I'm writing middleware that injects `user_profile_id` into our Claude traffic on Amazon Bedrock. What exclusions should it have?**

Build in two. First, skip requests to Claude Opus 4.1. It is the one model that doesn't accept a user profile ID, and a request that includes one can fail with a `400`. All other models accept the ID. Second, skip batch inference jobs, which should go out without the ID as well.

Account for the consequence in your reporting: a user profile ID is what attributes a request to an end customer, so anything sent without it is unattributed. That covers your Claude Opus 4.1 calls and your batch inference jobs on Bedrock.